A plant engineer at a manufacturer keeps hearing about AI that answers questions on a screen. He is curious whether there is a term for AI that is part of the machines and methods by which goods get made.

The UST case study on claude.com uses the term physical AI. It describes physical AI as "intelligence built into the equipment and engineering processes that produce the things people use." The description has two parts, equipment and engineering processes.

The case study said that UST, a global digital transformation company whose clients include manufacturers, was bringing Claude to physical AI through its partnership. UST works at the intersection of software and the physical world. On its hardware validation platform, for instance, Claude compares live equipment data against a digital twin, which is a virtual replica of the hardware.